A mobile developer wrote a custom helper agent for Claude Code that checks translations, and she wants a script to run whenever it starts. She put the agent's filename into the hook's filter, and the script has never fired.

Matchers on Claude Code's `SubagentStart` and `SubagentStop` hooks filter by agent type name. For a custom subagent, that name is the `name` field in the agent's frontmatter, not the filename. Her frontmatter says `name: translation-checker`, so that is the value to use:

```json
{
  "hooks": {
    "SubagentStart": [
      {
        "matcher": "translation-checker",
        "hooks": [
          {
            "type": "command",
            "command": "/path/to/on-start.sh"
          }
        ]
      }
    ]
  }
}
```

For built-in agents, the type is the agent's name, such as `general-purpose`, `Explore` or `Plan`. The same values work under `SubagentStop`, which runs when the subagent has finished responding. Subagents shipped by a plugin differ: they use a plugin-scoped identifier such as `my-plugin:reviewer`.